Owl, previously called "Has Anyone," is FutureHouse's AI agent for novelty assessment. It determines whether a research idea has precedent, which helps researchers avoid duplicating existing work. FutureHouse's Skarlinski explained: "Owl emphasizes recall, searching across fields to determine if your hypothesis is truly novel."